**libyuv in the Zoom Video SDK Linux guide**

libyuv is the library that the Zoom plugin's Video SDK Linux guide recommends as the optimized way to convert YUV420 video frames to RGB. The guide is the file `raw-data-vs-canvas.md` in the partner-built Zoom plugin of Anthropic's knowledge-work-plugins repository. YUV420, also called I420, stores a frame as separate Y, U and V planes. The conversion code pulls in one header, and the library comes from an apt package.

```cpp
#include <libyuv/convert.h>
```

```bash
sudo apt install -y libyuv-dev
```